If you deployed the Claude Enterprise MCP tunnel stack with Argo CD, Kustomize or plain `kubectl apply` and a maintenance step offers nothing specific to your tool, use the Helm version of that step. Those commands are written for `values.yaml` and the name `mcp-tunnel` unless noted, so swap in your install's actual name throughout when you chose another one.